Installed does not mean running for the database servers in `cloud` environments of Claude Managed Agents (beta). The `psql` and `redis-cli` clients are present, and so is the server software behind each of them, yet by default neither server has been started. Those two servers are PostgreSQL 16 and Redis 7. A third database is available by another route, through language bindings such as the `sqlite3` module in Python: SQLite.